# Questions and answers: beta features, beta clients and undocumented fields in the Anthropic Python SDK

**How is a beta API feature switched on?**
Most beta features of the Claude API are reached through the client's `beta` property. The request names the feature by including its beta header value in the `betas` field.

**What does that look like for context editing?**

```python
from anthropic import Anthropic

client = Anthropic()

response = client.beta.messages.create(
    model="claude-opus-5-6",
    max_tokens=1024,
    messages=[{"role": "user", "content": "Hello, Claude"}],
    betas=["context-management-2025-06-27"],
)
```

The string `context-management-2025-06-27` is the header value for the context editing beta.

**Are any client classes in beta themselves?**
`AnthropicAWS` and `AnthropicGoogleCloud` are both beta clients. The first serves Claude Platform on AWS and is installed with `pip install "anthropic[aws]"`. The second serves Claude Models on Google Cloud (Anthropic managed) and is installed with `pip install "anthropic[google_cloud]"`.

**How do those two clients receive a workspace ID?**
Each constructor accepts `workspace_id`. Each client also has its own environment variable as an alternative: `ANTHROPIC_AWS_WORKSPACE_ID` for `AnthropicAWS`, and `ANTHROPIC_GOOGLE_CLOUD_WORKSPACE_ID` for `AnthropicGoogleCloud`.

**Can code read a response property that isn't documented?**
It can. The SDK is typed for the documented API, but its responses are Pydantic models that expose undocumented properties as extra fields. A property named `unknown_prop` would be read as `response.unknown_prop`. To see every extra field together, read `response.model_extra`, which returns a dict.